How does an interface know when Claude has moved from working a problem out to answering it? A developer of a fantasy-football lineup advisor has been guessing from pauses in the output in order to swap a status label. When streaming from the Claude API with the Anthropic Python SDK, no guess is needed. An event whose `event.type` is `"content_block_start"` marks the beginning of a content block, one section of the response, and `event.content_block.type` names its kind, such as `"thinking"` or `"text"`.

```python
with client.messages.stream(
    model="claude-opus-5-6",
    max_tokens=64000,
    thinking={"type": "adaptive", "display": "summarized"},
    messages=[{"role": "user", "content": "Who should I start at flex?"}]
) as stream:
    for event in stream:
        if event.type == "content_block_start":
            if event.content_block.type == "thinking":
                print("\n[Thinking...]")
            elif event.content_block.type == "text":
                print("\n[Response:]")
```